**`system content must contain at least one block` behind a gateway**

*Q: We see `messages.N: system content must contain at least one block` on Opus 5.5 in Claude Code. Our gateway filters unknown fields. Related?*

Very likely. On models such as Opus 5.5, Sonnet 5.5, Haiku 5.5, Fable 5.2, and Fable 5.1, Claude Code sets effort per turn with a beta header plus `output_config.effort` on `role: "system"` entries. Such an entry is either a system message or has empty content. Strip the field from an empty one and that `400` follows. Forward header and field, or stop both the field and the empty entries, for instance in managed settings:

```json
{
  "env": {
    "CLAUDE_CODE_DISABLE_EXPERIMENTAL_BETAS": "1"
  }
}
```